# Network Paths of a Self-Hosted Claude Agent SDK Container

The Claude Agent SDK, in both TypeScript and Python, runs each agent session as a `claude` CLI subprocess that your application spawns and talks to over stdio. That arrangement determines which component faces the network in each direction.

**Inbound.** The subprocess does not listen on the network. Clients reach the agent only through your own application: the container exposes an HTTP or WebSocket port, your code accepts requests on that port, and your code calls the SDK internally. Authentication sits one step further out, at a gateway in front of the agent container. Requests should already be authenticated by the time they arrive, because validating user tokens is not the agent's job.

**Outbound.** Model calls need HTTPS access to `api.anthropic.com`. A deployment on Amazon Bedrock or Google Cloud's Agent Platform needs the provider's regional endpoint instead. The list grows with the agent's tools: when an agent uses MCP (Model Context Protocol) servers or external tools, those endpoints must be reachable too.

In production, outbound traffic should pass through an egress proxy, which is an intermediary that sits between the container and external services. It has three duties:

1. Enforce domain allowlists.
2. Inject credentials into requests.
3. Log requests.

A request to an email triage agent therefore crosses these components in order. The gateway authenticates the client, the application receives the request on its exposed port and calls `query()`, the subprocess does the work, and its calls to the model and to external tools leave through the egress proxy.